A freelancer is building a custom Zoom window for an online chess club. He cares only about knowing when the video area is torn down, and he wonders whether he can skip the teardown callbacks for shared content and the immersive view.

He cannot. In Zoom Windows Meeting SDK v6.7.2.26830, the Custom UI mode interface `ICustomizedUIMgrEvent` has 3 methods, and the partner-built Zoom plugin's Virtual Method Implementation Guide (anthropics/knowledge-work-plugins) states that all 3 are always required:

```cpp
class CustomUIMgrEventListener : public ICustomizedUIMgrEvent {
public:
    void onVideoContainerDestroyed(ICustomizedVideoContainer* pContainer) override;
    void onShareRenderDestroyed(ICustomizedShareRender* pRender) override;
    void onImmersiveContainerDestroyed() override;
};
```

The first reports that the SDK destroyed a video container, the second a share render and the third an immersive container. Leaving one out produces an abstract class error when compiling. The guide also says the app must null out its own pointers in these callbacks to avoid dangling references.